**I maintain PHP, Ruby and C# services that call Claude and never set an API version myself. When does the version they send change?**

It changes when you upgrade to the client SDKs that Anthropic released on October 21, 2026. Those releases began sending the new API version `2026-10-21` by default. For your stack they were PHP SDK 1.0.0, Ruby SDK 2.0.0 and C# SDK 13.0.0.

The rest of the set was Python SDK 2.0.0, TypeScript SDK 1.0.0, Go SDK 2.0.0, Java SDK 3.0.0 and the `ant` CLI 2.0.0.

Plan for two kinds of change when you upgrade. One comes from the new API version itself, covered by the guide "Migrating to API version 2026-10-21." Separately, these SDK and CLI releases contained breaking changes that don't depend on the API version.